**I allowlisted `example.com` in my Managed Agents environment, yet `www.example.com` is blocked. Why?**

Entries in `allowed_hosts`, the hostname allowlist for `limited` networking in Claude Managed Agents, match strictly. A bare hostname covers that exact host only, so `example.com` does not match `www.example.com`.

A wildcard works the other way: `*.example.com` matches every subdomain of `example.com`, including `www.example.com`, but leaves out `example.com` itself. To reach both the bare domain and its subdomains, list both forms:

```json
{
  "networking": {
    "type": "limited",
    "allowed_hosts": ["example.com", "*.example.com"]
  }
}
```

If `www.example.com` is the only subdomain you need, name it directly instead of using the wildcard.